Choose an operating account with only the file access a review requires when deploying a scheduled reviewer built on the Python Claude Agent SDK. The agent's reads follow the job user's own permissions, so that account forms one of two layers scoping what gets read. The other layer in the Claude Cookbook's scheduled repository reviewer is the path-scoped `Read` entry in `allowed_tools`, which holds the `Read` tool to the repository under review.